**Q: Just checking my mental model. When a user approves my Zoom app, Zoom redirects back with the access token and I start calling APIs, right?**

Not quite: the redirect brings back an auth code, and your app has to trade that code for the access token. The authentication reference of the Zoom plugin, in Anthropic's knowledge-work-plugins repository, lays out the OAuth 2.0 flow for apps acting on behalf of users in six steps:

1. The user clicks "Connect with Zoom".
2. The app redirects to the Zoom authorization URL.
3. The user grants permission.
4. Zoom redirects back with an auth code.
5. The app exchanges the code for an access token.
6. The app uses the token to call APIs.

Your model skips the fifth step, the exchange.